**Finding out which Claude Code release you have**

Before relying on a newly announced Claude Code feature or bug fix, it helps to know which release is installed. Anthropic's Claude Code changelog organizes its release notes by version number, covering additions, improvements and fixes, and it is generated from the CHANGELOG.md on GitHub. To get the number to compare against those notes, run this command:

```
claude --version
```